**Q: I'm porting a one-letter quiz grader to `claude-opus-5-6`. The old code used a prefill and `max_tokens=1`. Do I just drop the prefill and keep the limit at 1?**

Raise the limit as well. `claude-opus-5-6` has thinking on by default, and thinking tokens count toward `max_tokens`. A value such as `1024` leaves room. Send the Messages API only a `user` message, and let the `system` prompt tell Claude to reason in its thinking and reply with the bare letter. In Python:

```python
message = anthropic.Anthropic().messages.create(
    model="claude-opus-5-6",
    max_tokens=1024,
    system="Answer with only the letter of the correct option. Work it out in your thinking first. The reply is plain text with no Markdown and holds nothing but the answer.",
    messages=[
        {
            "role": "user",
            "content": "What is Latin for ant? (A) Apoidea, (B) Rhopalocera, (C) Formicidae",
        }
    ],
)
```

The limit is named `maxTokens` in Java and PHP, and `MaxTokens` in C# and Go.